**Which Claude Enterprise MCP tunnel troubleshooting steps apply to your install?**

Three questions determine whether a troubleshooting step for an MCP tunnel fits your situation and how to run it.

**Is the tunnel from the research preview?** Have an Owner or Primary Owner look at its page, reached in claude.ai through **Organization settings > Tunnels** at https://claude.ai/admin-settings/tunnels. Any one of three signs marks a research preview tunnel: a **Beta** badge, a **Beta token**, or a missing **Connect tokens** section. For these tunnels the troubleshooting steps hold on release 3.0.0 and later. Before 3.0.0, the options are to upgrade from the research preview or to contact your Anthropic account team.

**How was it deployed?** Unless a step says otherwise:

| Deployment | Rule |
| --- | --- |
| Helm | Commands use `values.yaml` and the name `mcp-tunnel`. |
| Docker Compose | Commands run in the install's deployment directory. |
| Argo CD, `kubectl apply`, Kustomize | Use the Helm instructions where the tool lacks its own. |
| Any install with another name | Substitute that name for `mcp-tunnel` throughout. |

**Is the workload running?** The tunnel client's `doctor` command diagnoses a client that never connects, and it runs inside a live container. On Helm, pick a pod that isn't Ready. If its status is something other than `Running`, treat the problem as a rollout that doesn't finish. Otherwise run:

```bash
kubectl -n mcp-tunnel exec <pod> -c tunnel-client -- \
  /tunnel-client doctor --config /etc/tunnel-client/config/tunnel-client-config.yaml
```

On Docker Compose, a stopped container sends you to `docker compose logs tunnel-client` for the error. A running one accepts:

```bash
docker compose exec tunnel-client /tunnel-client doctor --config /etc/tunnel-client/config.yaml
```